**The Tomorrow.io weather app for Claude has both a Weather Forecast and a Weather Summary widget, and they sound like the same thing to me. What's the difference?**

They cover different time spans. In the Tomorrow.io Weather MCP App, the Weather Forecast widget shows current conditions plus a 6-day outlook for any location. The Weather Summary widget is a quick snapshot: it gives a 24-hour forecast written in natural language and a today-vs-yesterday comparison. Someone looking several days ahead for a trip would find that range in Weather Forecast. Someone who wants to know what the next 24 hours hold, or how today compares with yesterday, would find that in Weather Summary.